The firewall at Adaeze's engineering consultancy blocks outgoing traffic by default. She has routed an MCP server and its authorization server through one MCP tunnel so that staff connect from Claude without consent screens, and she now needs a list of outside hosts to open.

The sign-in method is Enterprise Managed Auth, available on Claude Team and Enterprise plans. Claude presents a signed JWT called an identity assertion, and the authorization server verifies the signature with keys from the assertion's issuer. That server therefore needs outbound HTTPS to:

- **The issuer, for keys**: `identity.anthropic.com` when Claude issues the assertions, or the organization's identity provider when the provider issues them.
- **`claude.ai`**: needed if the authorization server uses Claude's Client ID Metadata Document to register Claude as a client.

Adaeze's server takes Claude-issued assertions and uses that document, so she allows both `identity.anthropic.com` and `claude.ai`.